**Pointing at part of a page, or sending a picture to a site**

Explaining in text which control on a crowded page is meant takes time. A Claude in Chrome user can instead screenshot just that region of the screen, or upload an image, so Claude sees the precise field or button; this is visual context sharing. A different need is getting a picture into a website, for example attaching it to an expense report or a form. Handing Claude the image along with its destination covers that case, and the feature is called image uploads.